**Adding a second region to a Claude deployment on Google Cloud**

A model that an application already uses in one region, say `"us-east5"`, may not be on offer in another such as `"europe-west1"`. Regions don't all carry the same Claude models on Claude Models on Google Cloud (Google managed), so availability should be confirmed for the new region before the deployment goes there. Two resources answer the question: Google Cloud's "Anthropic Claude models on Agent Platform" page, and Model Garden, where the search term is "Claude".